**Finding the wallet address in an uploaded CSV**

A wallet file uploaded for import into Tres Finance may lack a column called `address`. The prescribed response is a question: Claude asks the user to map the column that holds the wallet addresses. This handling is one of the error and recovery rules of tres-wallets-upload, the wallet onboarding skill shipped in the TRES Finance plugin for Claude Code.